# How to keep less admin console configuration on Claude Desktop devices

Claude Desktop managed through the Enterprise Admin Console stores part of its last downloaded configuration on each device, starting with version 2.7032.0. One switch shrinks this copy to the organization ID and restrictions.

## Before you start

Check which versions your users run. Releases older than 2.7032.0 ignore the switch and keep the whole configuration except secrets.

## Steps

1. Open **Organization settings**.
2. Under **Desktop 3P**, go to the **Telemetry & updates** page.
3. Turn on **Keep only your organization ID and restrictions on disk**.

## When devices change

An open app needs no relaunch. It trims its copy at its next configuration check, which runs every 10 minutes by default. A closed app trims its copy at the next launch that downloads the configuration.

## What to prepare for

* **Crash reports stop.** Starting with the first launch after a device has trimmed its copy, the app sends Anthropic no crash reports, even if **Block essential telemetry** is off. An app that was already running continues to send them until it relaunches. Plan to gather logs from affected devices yourself when you need support.
* **Some diagnostics continue.** Error stack traces and performance timings still leave the device as long as **Block essential telemetry** is off.
* **The sign-in screen changes.** It can't display your organization's name until the app has downloaded the configuration.